**Q: Can one URL serve as both our gateway and our authorization server's token endpoint in Claude Tag? It would save us a slot.**

No. In Claude Tag's **Federated agent access**, an address is either a gateway or a token endpoint within your organization, not both. The reason is that a token sent to the gateway could be replayed to the authorization server as a grant. If you enter a connected gateway's address as the token endpoint in the **Connect an authorization server** dialog, you'll see "That address is already connected as a gateway. Enter your authorization server's own addresses, or remove the gateway first." Give the two separate addresses, and note that gateways and token endpoints share the organization's limit of 5 registered addresses.